**Rolling out a subagent fix takes two updates**

Correcting the system prompt of a code-review agent creates a new version of that agent, but three other agents that delegate to it don't pick the fix up. The Claude Managed Agents beta never modifies an agent because another agent it references was updated. Each of the three still points at the earlier version until it is updated itself with a list that references the new one. The list to send is `predefined_agents`, under `subagents` or `workflows` in the `multiagent` block.